On Microsoft Foundry, put customers ("end customers") eligible for zero data retention (ZDR) in an Azure subscription that has Legacy ZDR, put the others in a separate subscription, and give your Anthropic account team each group's subscription IDs. Amazon Bedrock needs separate AWS accounts, with each group's account IDs sent to that team. Claude Models on Google Cloud (Google managed) needs separate projects, and the team gets the project numbers labeled by group. Separate workspaces do the job on Claude Platform on AWS, Claude Models on Google Cloud (Anthropic managed), and the Claude API. This split is called separating eligible traffic.